`sk-ant-admin` is the prefix of an Admin API key, which organization admins create in the Claude Console. It is one of two API key types that work on most endpoints of Anthropic's Admin API, the API for managing an organization under `/v1/organizations/*`. The other type is an organization-scoped API key linked to a user or a service account. Neither covers every endpoint: the service account, federation issuer and federation rule endpoints reject API keys and require an `org:admin` OAuth token.